Reference data goes in, artifacts come out: a cloud-sandbox session in Claude Managed Agents (beta) supports both without pasting file contents into messages. A developer might upload server logs, which the agent reads from `/mnt/session/uploads/`, and later download the analysis that the agent saved to `/mnt/session/outputs/`. The Files API handles each direction. The inbound side is called file resources, the outbound side session outputs, and the pair amounts to a two-way file bridge between host and agent.